**How does `/feature-dev` explore my repo? One agent or several?**

Several. In Phase 2, Codebase Exploration, the Feature Development Plugin's `/feature-dev` command directs Claude to launch 2-3 code-explorer agents in parallel. Each should trace through the code comprehensively to understand abstractions, architecture and flow of control, and each targets a different aspect of the codebase, such as similar features, high-level understanding, architecture or user experience. One of the command's example agent prompts reads: "Find features similar to [feature] and trace through their implementation comprehensively".